**Code review: ranking document summaries with `claude-haiku-5-5`**

This Python code is the body of `rank_documents(query, top_k=3)` from the Claude Cookbook's Summary Indexed Documents example, a RAG design that scores a stored summary of each document against a query. The helper `get_text` returns a response's text.

```python
ranked_scores = []
for summary in self.summaries:
    prompt = f"Legal document summary: {summary}\n\nLegal query: {query}\n\nRate the relevance of this legal document to the query on a scale of 0 to 10. Only output the numeric value:"
    response = client.messages.create(
        model="claude-haiku-5-5",
        max_tokens=1024,
        output_config={"effort": "low"},
        messages=[{"role": "user", "content": prompt}],
    )
    match = re.search(r"\d+(?:\.\d+)?", get_text(response))
    ranked_score = float(match.group()) if match else 0.0
    ranked_scores.append(ranked_score)
ranked_indices = np.argsort(ranked_scores)[::-1][:top_k]
return [(self.documents[i]["id"], ranked_scores[i]) for i in ranked_indices]
```

**Model choice.** Haiku is here because it is cheaper and faster for ranking. The same class reserves `claude-sonnet-5-5` for writing summaries and extracting clauses.

**Call structure.** Every summary gets a separate Claude API request at low effort, and the prompt asks for nothing but a number from 0 to 10.

**Parsing.** The regular expression takes the first integer or decimal in the reply. A reply without a number scores 0.0 instead of raising an error.

**Selection.** `np.argsort` orders the scores ascending, `[::-1]` reverses them, and `[:top_k]` keeps three by default. The caller receives (document id, score) pairs.

**Suggested changes.** The method shown makes a single ranking pass and stores no rankings between queries. The Cookbook recommends caching summaries and initial rankings to improve performance on repeated queries, and considering several rounds of reranking for more precise results, especially with larger document sets. It also advises experimenting with summary length to balance conciseness against informativeness.